**A half-written block vanished from the response**

A user interface has rendered three finished blocks and part of a fourth when `claude-opus-5-6` refuses and a fallback model takes the turn. In the resulting `content`, the three finished blocks are present and the partial one is gone, so the interface should clear it too. The refusal may even have come inside a tool call, which doesn't prevent the fallback. This is how the Claude API behaves when a request uses server-side fallback together with the Resumable Messages beta.